`client.files.delete` removes a file from the Claude Files API. Pass it the file ID and await the call. The method is part of the Anthropic TypeScript SDK and needs no beta header on version 0.119.0 or later. A file that is not deleted persists, unless it was given an optional expiry, in which case it lasts until that expiry.

```typescript
await client.files.delete("file_011CNha8iCJcU1wXNR6q4V8w");
```